Ninety percent algorithmic generation and ten percent essential parameters is the mix set for the p5.js sketches that express an algorithmic philosophy, a generative aesthetic movement that Claude writes before coding. The user's request feeds that philosophy as a foundation, and the instructions add that "it should not constrain creative freedom." Both the 90% to 10% split and this treatment of user input come from algorithmic-art, a skill in Anthropic's anthropics/skills GitHub repository.